Worked Example: Following Up After a Team Sync with Spinach AI and Claude

Suppose a project lead has finished a week of team syncs that are part of her Spinach AI meeting history, and she has added the Spinach AI plugin to Claude from the marketplace on claude.com. The plugin's listing says that it gives access to summaries, key decisions and action items from those syncs, so she starts with a question about the recent discussions: "What did we decide in the last sync?"

Her second request concerns unfinished work. Tracking open tasks is one of the uses that the listing names, so she asks which action items remain open. She then asks Claude to recall a specific project detail that came up in an earlier meeting, which is another use that the listing describes.

The last step turns the meeting context into writing. According to the Spinach AI listing, users can draft three kinds of documents from that context without leaving the chat: follow-up emails, project updates and strategy documents. She asks first for a follow-up email to the attendees that covers the decisions and the open items, and next for a project update built on the same meetings. A strategy document would be a third option in the same conversation.

The prompts here are illustrations of the listed uses, and the listing does not prescribe any particular wording.